**What do the four D's stand for in the small business AI course on Claude Academy?**

They stand for Delegation, Description, Discernment, and Diligence. Together these make up the 4D Framework, which is the backbone of the Claude Academy course "AI Fluency for small businesses". The course presents them as four interconnected competencies that ground every productive AI collaboration in a business. By the end, you should be able to define AI Fluency, define the 4D Framework, and explain how each of the four competencies applies to small business work.